**Q: Scope for managing a whole account's Zoom phone numbers, BYOC and peering included?**

That is `phone:write:admin`. The classic OAuth scopes reference in the Zoom plugin (`partner-built/zoom-plugin` in `anthropics/knowledge-work-plugins`) associates it with "Create phone numbers", "Activate phone numbers", "Assign phone numbers", "Update a phone number" and "Delete a phone number". "Add BYOC phone numbers" is on the same list. For peering, the scope covers "Add peering phone numbers", "Update peering phone numbers" and "Remove peering phone numbers". It also includes "Assign a phone number to SMS campaign". The reference describes the scope as "View and manage all users' phone information".